**Detecting a declined request without matching on words**

A support-platform developer, Yuki, tries to spot declined requests by searching replies for phrases like "I can't help". She wants a dependable signal for replies stopped on policy grounds, and some detail for her logs.

The Claude Messages API provides both. `stop_reason: "refusal"` means that streaming classifiers intervened to handle a possible policy violation. The response's `stop_details` field gives structured information about why output stopped: `type` is `"refusal"`, `category` is the policy category that triggered it, and `explanation` is human-readable text.

```json
{
  "stop_reason": "refusal",
  "stop_details": {"type": "refusal", "category": "general_harms", "explanation": null}
}
```

Yuki branches on `stop_reason` and then reads `stop_details`. That field is null when the `stop_reason` has no additional detail to report, so her code checks for null before reading `category` or `explanation`, each of which can also be null.